**Why the segments join cleanly**

Matching codec, resolution and audio parameters across clips are what the QuickDesign skill's voice-continuity workflow relies on when it assembles the finished video. The segments match because each one comes straight from Seedance 2.0 R2V (reference-to-video) as a fresh generation. Once segments 1 through N exist, the workflow's last step combines them, either with `ffmpeg -c copy` or with the QuickDesign CLI command `quickdesign video concat`.